Twenty-four hours after a client fetches the first page of a local session's messages from the Compliance API, the cursors for that pass through the transcript expire. The clock starts at the first page, not at the most recent one. This matters when a 503 interrupts an export and the session, one that ran on a user's machine, is deferred to a later run. The returning client begins that session's walk over instead of resuming, which means sending the messages request without the `page` parameter.